**Glossary: tool vocabulary in Claude Managed Agents (beta)**

**Built-in tool.** This is a tool that Claude Managed Agents itself supplies, such as `bash` or `web_fetch`. Claude can use it autonomously while a session runs.

**Agent configuration.** The developer decides here which tools exist for the agent, by listing them in the `tools` array.

**`configs` array.** This array belongs to the built-in toolset entry, `agent_toolset_20260401`, and it turns individual tools off or overrides their settings. The C# and Go SDKs spell it `Configs`. An entry points at its tool through `name`, whose value is a built-in tool name. An entry may also carry a `type` field, which is optional and repeats the same value:

```json
{ "name": "web_search", "type": "web_search", "enabled": false }
```

**Custom tool.** A custom tool is defined by the developer and executed by the developer's own application, separately from Claude. The application hands the result back, and Claude uses it to carry on with the task.

**MCP connector.** This is the route for giving an agent the tools of an MCP server, and it is used in place of custom tools for that purpose.

**Session.** A session is the setting in which Claude uses its tools. It is a stateful resource, and its transcript stays in place until you delete it.

**Zero data retention (ZDR).** Claude Managed Agents is not eligible for ZDR. The one exception is self-hosted Managed Agents under Legacy ZDR.